Partway through a long refactoring session in Claude Code, a backend developer named Priya wants a glance-sized view of how much room is left in the conversation. She would also like something small enough to read through before she loads it.

Token Weather fits both wishes. It is a Claude Code mod, meaning a plugin with a hooks module that can draw its own UI, and it lives in the folder `claude-code/mods/token-weather` of the GitHub repository anthropics/claude-code-playground. It draws a live forecast of the context window in the band above the prompt. Of the repository's three mods it is the smallest: a single hooks module that reads real usage figures and draws one line of UI. The repository shares it as-is, and it is not an official Anthropic product.